**Download CSV in Code Review admin settings**

Download CSV is a button in the Code Review admin settings, added with the Claude Code 2.1.323 release on November 12, 2026. It exports review costs per repository. The costs can be broken out by month, week or day, and the export can cover one repository, one GitHub organization or all of them.